A bootcamp graduate is building her first tool for use inside video meetings and has put everything in one file. She can't decide where login tokens belong or which part should talk to Zoom's servers.

The In-Meeting Apps guide in the Zoom plugin, from Anthropic's knowledge-work-plugins repository, splits a Zoom App into two halves. The frontend runs in Zoom's embedded browser. It uses the `@zoom/appssdk` package, calls `zoomSdk.config()` and `zoomSdk.getMeetingContext()`, and reaches the backend with `fetch`:

```javascript
fetch('/api/data')
```

The backend is an Express/Node.js server with four jobs: OAuth token exchange, REST API calls, token storage (the guide names Redis for this) and business logic. Following that layout, she keeps the SDK calls in the page that Zoom displays, and moves the token handling and the REST API calls to the server.